Before starting an immersive layout, the Zoom plugin's quick start declares fifteen capabilities. Eight come in pairs: `runRenderingContext` and `closeRenderingContext`, `drawParticipant` and `clearParticipant`, `drawImage` and `clearImage`, `drawWebView` and `clearWebView`. The other seven are `getRunningContext`, `getMeetingParticipants`, `onParticipantChange`, `postMessage`, `onMessage`, `sendAppInvitationToAllParticipants` and `onRenderedAppOpened`. All go in the `capabilities` array, next to `version: '0.16'`, of the Zoom Apps SDK call `zoomSdk.config()`. The SDK object is imported this way:

```javascript
import zoomSdk from '@zoom/appssdk';
```